Lucia did everything she expected to: she ran `/login` with her claude.ai account, restarted Claude Code, and is on a version later than v2.1.273. Her translation-review instructions from claude.ai still don't appear in `/skills`. Months ago she had configured `apiKeyHelper` for another project and forgotten about it.

Other credentials can block skill sync, which is the download of an account's claude.ai skills into terminal sessions. Without `CLAUDE_CODE_SYNC_SKILLS`, a Claude Code terminal session doesn't sync when a profile or federation credential ranks above the user's login, or when `ANTHROPIC_AUTH_TOKEN`, `CLAUDE_CODE_OAUTH_TOKEN`, or `apiKeyHelper` is set. Lucia should check for each of these. Removing the leftover `apiKeyHelper` clears that obstacle, provided that none of the other credentials applies and the session isn't a kind that never syncs, such as bare mode.